A support lead named Tomasz has installed a Claude Code plugin that connects to his team's ticket service, and he wonders when he will be asked to log in and whether he must copy a secret from somewhere.

If the plugin's MCP (Model Context Protocol) server uses OAuth, the login happens in his browser. According to the authentication reference in the plugin-dev toolkit's mcp-integration skill, Claude Code automatically handles the complete OAuth 2.0 flow for SSE and HTTP servers, in this order:

1. The user attempts to use an MCP tool.
2. Claude Code detects that authentication is needed.
3. It opens a browser for OAuth consent.
4. The user authorizes in the browser.
5. Claude Code stores the tokens securely.
6. Tokens are refreshed automatically.

Tomasz's part is to try a tool and then approve access in the browser window that opens.